An engineer at an insurer is racing to get a first autonomous AI workflow running. To save time, she proposes skipping the work that would let the team see what the system is doing and trace how it reached each result, and adding it in a later release.

Anthropic's article "Building AI agents for financial services" (October 30, 2025) advises the opposite. It tells teams to build observability and traceability into agentic solutions from day one, so that the agent's behavior can be seen and its steps followed back. The article gives two reasons of different weight: "You'll want it simply from a troubleshooting perspective, but you'll definitely need it from a regulatory one." By this advice, both capabilities belong in the engineer's first release, where they help her debug and also meet the regulatory need that the article describes.